In Anthropic's customer-support plugin, the `/draft-response` skill names a tone for each support situation and lists its characteristics. Accountable, used for delayed delivery, is honest, apologetic, action-oriented and specific. Candid, used for bad news, is direct, empathetic, solution-oriented and respectful. Urgent, used for an issue or outage, is immediate, transparent, actionable and reassuring. Executive, used for an escalation, is composed, ownership-taking, plan-presenting and confident.